**Waiting for a stream to finish in Ruby**

Suppose you have opened a streaming request with `client.messages.stream` in the Anthropic Ruby SDK and want your code to pause until the whole stream has been read, without writing a loop over its events. The returned `MessageStream` has a method that blocks until reading is complete, and its name is `until_done`.

```ruby
# stream is a MessageStream
stream.until_done
```